Wrapping the failing step in a retry loop hasn't helped the team behind a laundromat-status app. Their GitHub Actions job passes `--federation-rule`, `--organization-id`, `--service-account-id` and `--identity-token-file` to several `ant` commands, and only the first one succeeds.

The job uses Workload Identity Federation (WIF) on Claude Platform, which exchanges an identity token for an access token. The `ant` CLI takes its settings from those flags or from the federation environment variables, but with either one every command exchanges the identity token again. By default, Anthropic accepts an identity token with a `jti` claim only once, and GitHub Actions tokens carry that claim. A second command presenting the same token is rejected, and moving from flags to variables changes nothing.

A federation profile is the fix for any workload that runs more than one `ant` command, because the profile caches the access token between commands.